**New to this. What am I allowed to put as the value of a telemetry label in the Claude apps gateway? Can I write something like "US East"?**

"US East" fails because of the space. Values under `telemetry.resource_attributes`, the `gateway.yaml` key that adds fixed labels to session telemetry, must be printable ASCII with no spaces, and they can't contain any of these characters: `, ; = \ " %`. A number, `true`, or `false` has to be quoted.

```yaml
telemetry:
  resource_attributes:
    region: us-east
    tier: "2"
    canary: "false"
```

If a value breaks one of these rules, the gateway refuses to start, and the startup error tells you which label caused it. The key needs Claude Code v2.1.281 or later on every gateway replica.